**Can every Claude Enterprise organization create and edit Claude Tag domain entries? Our organization stores its data outside the US.**

Some can't, and yours is in that group. The Claude Tag API is a beta for Claude Enterprise organizations only, and among those, certain organizations have restricted changes: they can't add or update domain entries. A domain entry is a rule in a Claude Tag Bundle that allows or blocks Claude's network requests to named hosts. Organizations with restricted changes include those that store data outside the US. That category is one example and may not be the only one, so any organization should confirm whether the restriction applies before building automation that adds or updates entries.